`BetaManagedAgentsDeployment` is the object that the Claude API's beta Create Deployment endpoint, `POST /v1/deployments`, returns. It carries `type: "deployment"` and a unique `id`. In Managed Agents, a deployment is a configured instance of an agent. It binds that agent to everything required for autonomous running: an environment (the container configuration for its sessions), credentials, the initial events sent to each session right after creation, and an optional schedule.